Marguerite, a data analyst at a publishing company on Claude Enterprise, wants a chart showing only the projects billed as coding work. She adds `filter[]=product:claude_code` to her request and gets a 400 error back.

The Claude API's Get Project Usage endpoint (`GET /v1/organizations/analytics/projects`) returns `product` as a field on rows, but it does not accept `product` as a `filter[]` or `group_by[]` dimension. Filters support `project_id`, `rbac_group_id` and `user_id`. Grouping supports `rbac_group_id` and `user_id`. An unsupported dimension in either parameter returns 400. To get her chart, Marguerite fetches the rows without that filter, using a key with the `read:analytics` scope, and selects those whose `product` equals `claude_code` in her own code. Rows where the product is not known omit the field, so she handles them separately.